**Q: What are my options for uploading to Zoom Clips through the API? Is multipart supported?**

Multipart upload is supported. The Clips reference in the partner-built Zoom plugin for Claude lists three POST operations under the Zoom Clips API's Upload tag:

```http
POST /clips/files
POST /clips/files/multipart
POST /clips/files/multipart/upload_events
```

`POST /clips/files` uploads a clip file and has the operation ID `UploadClipFile`. The other two handle multipart uploads. `POST /clips/files/multipart` uploads clip multipart files, with the operation ID `UploadIqMultipartClipFile`. `POST /clips/files/multipart/upload_events` both initiates and completes the multipart file upload for a clip. All three paths begin with `/clips/files`, and none of them takes a `{clipId}` in the path.